**Signing out a user gave me a 503. Does that roll everything back, and is it safe to retry?**

Nothing rolls back, and retrying is the right move. When the Claude API's Sign Out User endpoint, `POST /v1/organizations/users/{user_id}/sign_out`, returns `503`, send the request again to finish the sign-out. Anything the first attempt already ended, such as a sign-in session, stays ended.

A `400` or `403` is a different case, because it is a refusal that says why the request was rejected. The endpoint is in beta for Claude Enterprise organizations, so the retry needs the header `anthropic-beta: admin-user-sign-out-2026-10-08` just like the first attempt.